**Viewing a file or directory with the beta Messages API memory tool**

Looking at a directory or a file through the memory tool of the Claude Platform's beta Messages API takes a `path` and the command value `"view"`. Specific lines can be selected by adding `view_range`, an array that must contain exactly two numbers; this field may be left out. The object for this operation is named `BetaMemoryTool20250818ViewCommand`.

```
command: "view"
path: string
view_range: optional array of number (minItems: 2, maxItems: 2)
```